**Recipe: let Claude fetch only what web search found (Python SDK)**

By default, the Claude API's web fetch tool accepts a URL that has appeared in any of three places: a user message, a client-side tool result, or an earlier web search or web fetch result. This URL validation exists for security reasons. A news-digest feature may want a tighter rule, in which search hits are the sole starting points. The optional `url_sources` parameter expresses it:

```python
import anthropic

client = anthropic.Anthropic()

response = client.messages.create(
    model="claude-opus-5-6",
    max_tokens=4096,
    messages=[{"role": "user", "content": "Digest recent battery research"}],
    tools=[
        {"type": "web_search_20250305", "name": "web_search", "max_uses": 3},
        {
            "type": "web_fetch_20250910",
            "name": "web_fetch",
            "url_sources": {
                "user_input": {"type": "none"},
                "client_tool_results": {"type": "none"},
                "server_tool_results": {
                    "type": "only",
                    "tools": [{"type": "tool_reference", "name": "web_search"}],
                },
            },
        },
    ],
)
print(response)
```

The two `"none"` values are needed because an omitted key defaults to `{"type": "all"}`. For `user_input`, `"all"` and `"none"` are the only choices; the two tool-result keys additionally take `"only"` or `"except"` filters.

The filter lists `tool_reference` objects. Under `server_tool_results` these name `web_search` or `web_fetch`, and each name must match a server tool in the same request's `tools` array. Removing the search tool while keeping this filter makes the request fail with an error. Under `client_tool_results`, the names must match client tools.

No filter can admit other server-side tools. Output from code execution, the MCP connector, and tool search is not an allowed URL source.

The recipe uses the basic tool version, and `url_sources` works equally with `web_fetch_20260209`, `web_fetch_20260309`, and `web_fetch_20260318`.